**Why a count to 10 ended at 4**

The reply "1, 2, 3, 4," to the request "Count from 1 to 10" is what Claude on Amazon Bedrock returns in an example from Claude Academy's Claude with Amazon Bedrock course. The count is cut short, and no "5" appears, because the Python call to the course's `chat` helper told Claude to halt on that string:

```python
messages = []
add_user_message(messages, "Count from 1 to 10")

chat(messages, stop_sequences=["5"])
```

A string that ends generation this way, and is itself omitted from the output, is a stop sequence.